`reconnectMcpServer()` in the TypeScript Agent SDK and `ClaudeSDKClient.reconnect_mcp_server()` in the Python Agent SDK make Claude Code try an MCP server again when called with the server's name. They apply when a plugin's stdio MCP server was skipped because a connection failed less than 15 minutes earlier, and they avoid the wait. An interactive Claude Code session offers the equivalent: run `/mcp`, select the server, then select **Reconnect**.